**Viewing summary evaluation results dynamically**

After an evaluation of Claude's summaries has run and produced results, those results can be explored dynamically. The Claude Cookbook's summarization guide performs its evaluations with Promptfoo, an open source toolkit for evaluating LLMs, so results must first be created there. With results in place, the dynamic view comes from this command:

```
npx promptfoo@latest view
```